**Q: I've only used Claude Code locally and I'm trying cloud sessions now. What happens to my repo and chat history, and do different data rules apply?**

In an Anthropic-hosted Claude Code cloud session, your repository is cloned into an isolated virtual machine (VM) that belongs to that session. Anthropic stores the session transcript, which is what lets you come back to the session later.

The rules don't change when you move to the cloud. Code and session data are subject to the retention and usage policies for your account type, and your prompts, code changes, and outputs follow the same data policies as local Claude Code usage.